**Experienced with OTel, confused by the tree: Claude's MCP spans hang off different parents, and some have none. What's the rule?**

MCP client spans record messages that the Claude API sends to an MCP server. A `tools/call` request, and any message about it such as its cancellation, sits under the `anthropic.mcp_tool_use` span for that tool use.

Other messages take their parent from context:

- Messages API: the request's `anthropic.messages.create` span.
- Managed Agents, during a turn: the `anthropic.session.turn` span.
- Managed Agents, while a turn is starting: the parent of that turn's span, if it has one.
- Managed Agents, before the session's first event: the `anthropic.sessions.create` span.
- Managed Agents, at any other time: no parent.

Parentless MCP client spans on Managed Agents are therefore expected.